**Once the agent has worked out what probably caused a latency spike, who ships the fix? My guess is it opens a PR and a person still has to look at it.**

That guess is correct. In the execution-investigation use case of Anthropic's guide "The AI Investment Firm", the agent first gathers evidence and ranks the likely causes when fills, latencies or P&L look wrong. After that, it proposes a fix in the form of a pull request, and an engineer reviews it. The agent's access to logs, tick data and configuration is read-only, so its contribution is the ranked diagnosis and the proposed change, while the review of that change belongs to the engineer.